The IDC Business Value Solution Brief for Claude Code, sponsored by Anthropic, estimated the impact of Claude Code on code modernization at four U.S. organizations. IDC found that code modernization and migration initiatives happened over 50 percent faster on average with the coding agent. The study also explained why migrations that had long been deferred were now in reach for these organizations.